AI Fluency for Scientists (beta), a Claude Academy course, teaches that the more specific your feedback to Claude, the better the next draft. In lesson 15 the learner decides which of five experiments is weakest and what is wrong with it, then sends this in the same chat:

```
I have feedback on these experiments. The weakest experiment is this: [the weakest experiment, and what's wrong with it]

Based on this feedback, give me some recommended improvements to all the experiments.
```